Foundation directories, meaning Candid and equivalents, appear among the grant channels in the grant-rfp-writer skill of Anthropic's Small Business plugin. The skill's opportunity-sources reference notes that foundation 990s are public and show exactly whom a foundation funded, for how much and for what. It calls this "the highest-signal free research available in the nonprofit space."